A workload that consumes 30 million input tokens and generates 4 million output tokens costs $150 at the base rates of Claude Sonnet 4.6 ($3 input, $15 output per million tokens). The same token counts come to $100 at $2 / $10. That lower rate belongs to Claude Sonnet 5.6, the current Sonnet model, which offers an identical 1M-token context window and the same 128K max output as the legacy Sonnet 4.6.